**Looking for an async flag in `tools`?**

A developer who searches a custom tool's definition for a background setting won't find one on the Claude Messages API. The same tool can get an ordinary result on one call and `status: "running"` on the next. The policy might be fixed for a tool that is always slow, or depend on whether a few seconds have passed without a result. It can also follow an input of the developer's own making, say `run_in_background`, that Claude fills in. This call-by-call decision is how async tools are switched on for a call.